**`crc.md` in the Zoom plugin**

`skills/rest-api/references/crc.md` is a REST API reference file in the Zoom plugin, a Claude plugin for planning, building and debugging Zoom integrations. The plugin sits under `partner-built/zoom-plugin` in Anthropic's knowledge-work-plugins GitHub repository. The file covers the Zoom Conference Room Connector (CRC) API and calls itself the "Authoritative endpoint inventory for Conference Room Connector." By its own account, it mirrors the official Zoom API Hub OpenAPI document for that product area.